**Why searches show no errors but page loads do**

After restricting a board game rules assistant to publishers' sites, its developer watches the session events. Attempts to open an outside page show up as failures, yet searches never report a refused site. Is the search restriction working?

It can be, because the two web tools in Claude Managed Agents (beta header `managed-agents-2026-04-01`) enforce `allowed_domains` and `blocked_domains` differently. `web_search` leaves out any result that its domain list does not allow, so the excluded result is simply absent. `web_fetch` is called for one URL, and when its domain list does not allow that URL, the agent receives an error result. That refusal appears as an `agent.tool_result` event with `is_error: true`, and the event's content names the error code `url_not_allowed`.

To confirm the search restriction, the developer inspects the hosts in the returned results rather than looking for an error.